**Apply settings first, then join the Zoom meeting**

An Electron developer deciding when to set options for a Zoom meeting should, where possible, apply them before the app joins. In practice the app configures meeting parameters and settings controllers once authentication is done and then calls on the meeting service to join or start. That recommendation comes from the "Lifecycle Workflow" page for the Electron Meeting SDK in Zoom's partner-built Claude plugin, which lists it among the reasons the order of steps matters.